A game design student named Tomasz has an Ultra plan and wants a personal page on Claude under a handle he picks. That page is a Claude profile, and the handle is a username. Both are in beta on Ultra plans, and profiles aren't available in Claude Mobile.

He goes to claude.ai, signs in to the account that should keep the username, and follows these steps:

1. Click your initials or name in the lower left corner.
2. Select "Create Claude profile."
3. Check that the email shown is the right account.
4. Under Username, enter the username.
5. Optionally add a name, bio, and links.
6. If the account can have a public profile and it should be public right away, turn on Public profile.
7. Read the terms, then agree to them.

The email check matters because a username can't be changed or transferred after it is chosen.